Away from your desk with only a phone, you can still kick off a Claude Code task or check how one is going. For work that runs in the cloud, the Claude app for iOS or Android gives you cloud sessions. For a session on your own computer, the app uses Remote Control, which drives local sessions from another device. These two options together make up Claude Code's mobile surface.